A university communications officer has hundreds of old articles and wants a rule for deciding which are stale or too slight to show up in search. The content gap analysis in the `/seo-audit` skill of Anthropic's Marketing plugin (anthropics/knowledge-work-plugins) uses two thresholds. Content freshness problems are pages that haven't been updated in 12+ months and may be losing rankings; the skill treats the ranking loss as a possibility, not a certainty. Thin content means pages with insufficient depth to rank, described as under 300 words for informational queries and lacking substance. The 300-word figure is stated for informational queries specifically. A short explainer of 200 words that nobody has touched in two years would be flagged on both counts, which gives the officer a starting list for updating or expanding.